**We settled on Claude Sonnet 5.6 for a support bot whose chats run for hours, so we summarize old turns and pass recent reasoning back. Any platform I should steer clear of?**

Amazon Bedrock is the one exception. The feature you're describing is compaction and preserved thinking: the API summarizes older messages, and thinking blocks in the turns you keep can stay valid. It's a Messages API beta that requires the `compact-2026-09-04` header.

Claude Sonnet 5.6 is supported on the other five platforms: the Claude API, Claude Models on Google Cloud (Google managed), Microsoft Foundry under either hosting (Anthropic or Azure) and Claude Platform on AWS. Amazon Bedrock's list includes Claude Sonnet 5.5 instead. Have the API write the summary, because thinking kept after a summary from your own code fails the prefix check against the conversation.